**Reviewing a label and a loading screen together**

A test-automation service for mobile apps has an agent that repairs broken test scripts. Because the agent writes code, the pull request labels its button "Claude Code Agent" and adds a text-art banner modeled on the look of Claude Code, a separate Anthropic product.

Both changes break the branding guidelines for partners integrating Claude Managed Agents, the beta product that runs the agent. "Claude Code" and "Claude Code Agent" are not allowed as names. The restriction reaches past words: Claude Code-branded ASCII art (pictures drawn with text characters) and visual elements that mimic Claude Code are also not allowed.

The reviewer asks for two fixes. The button text becomes "Claude Agent", which is an allowed wording, and the banner is replaced with artwork in the testing service's own brand.